Starting her first in-meeting app for a tutoring service, Grace knows that she wants to treat outside visitors differently from regular users. She isn't sure what to import or what setup has to come before checking who someone is.

The Guest Mode example in the Zoom plugin, from Anthropic's knowledge-work-plugins repository, shows the setup. It imports `zoomSdk` from `@zoom/appssdk` and calls `zoomSdk.config` before detecting the user's state:

```javascript
import zoomSdk from '@zoom/appssdk';

await zoomSdk.config({
  capabilities: ['getUserContext', 'authorize', 'promptAuthorize', 'onAuthorized'],
  version: '0.16'
});
```

The list names four capabilities. In the rest of the example, `getUserContext` reads the participant's authorization state, `promptAuthorize` asks the participant to authorize the app, and `onAuthorized` is the event for successful authorization. The example sets `version` to `'0.16'`. After this call, Grace can run `await zoomSdk.getUserContext()`.